Risk detection in self-hosted Claude Managed Agents works by comparison. Claude reads what the agent did in the session transcript and sets it against the agent's configuration, such as its instructions, its allowed tools, and its MCP servers. Acts that Claude flags include using a credential that the agent wasn't given, getting around a denial, and deleting data without asking.